**Q: I export Claude Code telemetry through OpenTelemetry. Can it show which team or plugin is spending the most, and can finance use those numbers as the bill?**

The metric you want is `claude_code.cost.usage`. It lets you follow usage trends across teams or individual people, and it helps you find high-usage sessions that are worth optimizing. To see what is behind the spend, group the metric by its `skill.name`, `plugin.name`, and `agent.name` attributes, which assign cost to particular skills, plugins, and subagent types.

Finance should not treat it as the invoice. Claude Code's cost metrics are approximations, so rely on them for trends and attribution, and take official figures from your organization's billing data.